The Claude API's Set Workspace Rate Limits endpoint (`POST /v1/organizations/workspaces/{workspace_id}/rate_limits/{rate_limit_id}`) answers a successful call with a body like the example 200 response below. Its top-level fields are `group`, `limits`, `models`, `rate_limit_id`, `type` and `workspace_id`, and the top-level `type` is `"workspace_rate_limit"`.

```json
{
  "group": {
    "id": "id",
    "display_name": "display_name",
    "type": "model_group"
  },
  "limits": [
    {
      "org_limit": 0,
      "source": {
        "type": "workspace"
      },
      "type": "type",
      "value": 0
    }
  ],
  "models": [
    "string"
  ],
  "rate_limit_id": "rate_limit_id",
  "type": "workspace_rate_limit",
  "workspace_id": "workspace_id"
}
```